A custom summarizer runs entirely in the developer's code, in place of the Claude API's beta compaction features, and needs no beta header or parameter. The developer writes the summarization call, its prompt and the history rewrite, then sends the summary as a message of their own. It can keep recent turns word for word and run in the background. On Claude models with preserved thinking, however, thinking in kept turns fails the prefix check, so the approach fits when a summarizer already exists and replaces the whole history.